**Is Claude's web search tool still limited to Anthropic's own API, or can I use it through a cloud provider?**

It reaches further than that. The web search tool is stable on the Claude API, Claude Platform on AWS, Claude Models on Google Cloud in both the Anthropic managed and Google managed forms, and Microsoft Foundry. What varies is the tool version you get. Google-managed Claude Models on Google Cloud offer only the basic `web_search_20250305`, without dynamic filtering, the feature where Claude filters search results with code before they enter its context window. Microsoft Foundry is listed with that same basic-only limit, with one exception: Foundry deployments hosted on Anthropic do support dynamic filtering.